**Tests passed on the new project. Is `docker compose down` on the old one all that's left for my Claude Enterprise MCP tunnel?**

Stop the old tunnel client first, then remove the project. In the no-gap Docker Compose procedure, the final command begins like this, with `OLD` holding the first project's name:

```bash
docker compose -p "${OLD:?}" stop tunnel-client && docker compose -p "${OLD:?}" down
```

A stopping tunnel client takes no new requests and gives open calls up to 60 seconds to end. Do this only once the new project's `mcp-proxy` log has shown `request completed` with status `200` or `202` and no tool call has failed. The rest of that same command writes the new project's name to `.env` as `COMPOSE_PROJECT_NAME`.